`bigid-access-graph` is one of the skills in the BigID plugin on the Claude marketplace. It builds an interactive access graph, drawing on data from BigID Access Intelligence, abbreviated ACI. According to the plugin's listing, the graph shows the relationships among four kinds of entities: users, groups, permissions and data resources.